**Skills directories for manually installing `create-mcp-app`**

The `create-mcp-app` skill, which teaches AI coding agents to scaffold MCP Apps, is installed manually by copying its folder into the agent's skills directory.

| Agent | macOS/Linux | Windows |
| - | - | - |
| VS Code and GitHub Copilot | `~/.copilot/skills/` | `%USERPROFILE%\.copilot\skills\` |
| Gemini CLI | `~/.gemini/skills/` | `%USERPROFILE%\.gemini\skills\` |
| Cline | `~/.cline/skills/` | `%USERPROFILE%\.cline\skills\` |
| Goose | `~/.config/goose/skills/` | `%USERPROFILE%\.config\goose\skills\` |
| Codex | `~/.codex/skills/` | `%USERPROFILE%\.codex\skills\` |
| Cursor | `~/.cursor/skills/` | `%USERPROFILE%\.cursor\skills\` |

This list is not comprehensive. Other agents may support skills in different locations, so check your agent's documentation.